Code that pulls `enrollment_token` out of a link like `https://portal.anthropic.com/enroll?enrollment_token=...`, or that builds such a link from pieces, depends on a format that can change. Neither should be done with a Verification Portal enrollment link. Take the whole string from the `url` field and the expiry timestamp from `expires_at`. Both fields arrive in the object that `POST /v1/user_profiles/{id}/action_urls` returns, identified this way:

```json
{
  "type": "user_profile_action_url",
  "url": "https://portal.anthropic.com/enroll?enrollment_token=...",
  "expires_at": "2026-03-15T11:00:00Z"
}
```